If a customer's question needs a walkthrough to answer, it belongs in a how-to article; if 1-3 sentences will do, it suits an FAQ. Such an article takes the customer's own question as its title, puts the answer in the very first sentence, and follows with these two sections:

```
## Details
## Related Questions
```

Details carries extra context or nuance when needed, and Related Questions links to other FAQs, which should be grouped and cross-linked. This is how the FAQ article type is defined in `/kb-article`, the knowledge base skill of the customer-support plugin in Anthropic's knowledge-work-plugins repository.